**Does an MCP proposal need a conformance scenario?**

Two questions decide whether a Model Context Protocol (MCP) proposal must have conformance tests before becoming `Final`. Is it on the Standards Track, and does it add or change something that a conformant peer could detect? Only when both answers are yes does the requirement apply. The detectable kind of change is called observable protocol behavior, and it is the scope boundary drawn by SEP-2484 (created 2026-03-27).